**Q: I added a tools folder to PATH in my PowerShell profile, and it works in my terminal. Shouldn't a local session in Claude Desktop's Code tab pick that up too?**

It won't, because Claude Desktop on Windows doesn't read PowerShell profiles. `PATH` is the list of folders your system searches for programs such as `npm`, so a folder that you added only in a profile isn't supplied to local Code tab sessions.

Set `PATH` in your Windows user or system environment variables instead. After changing it, quit Desktop and reopen it. `PATH` is one of the variables with its own instructions, so follow this route in place of the usual method of adding a variable to a saved local environment.